**`data/connect-token` while a Docker Compose switch is stalled**

`data/connect-token` is the file in a Docker Compose install's deployment directory where a Claude Enterprise MCP tunnel's connect token is stored. A token switch overwrites it with the new token first, then starts a second tunnel client to read it. Should that second client fail, the old tunnel client goes on serving. The file has already changed, though, so a restart of the old client makes it read whatever is stored there, which at that point is the new token.